Adding a repository entry to a Bundle with the Claude Tag API requires that the entry name something Claude's GitHub App reaches in a GitHub organization connected in claude.ai. If it doesn't, the request fails with `400`. Read `error.details.repositories` to find the entries at fault, then compare each with the claude.ai connection and with the App's installation. The error code in this beta API for Claude Enterprise organizations is `repository_not_available`.